Halfway through automating releases for a theater company's stage-cue plugin, the developer is stuck: the version she wants everyone to use has not cleared its check, and she wonders whether pushing another upload is harmless.

It may not be. During the setup of a release pipeline with Claude Platform's Plugins API, the plugin may not be pinned yet, meaning not yet fixed to a served version that someone chose. Members can lose an unpinned plugin after an upload.

To look at the content scan again, she needs no upload at all. She repeats the pipeline step **Check the scan of the version you want served**. While the scan is `processing`, she is also free to move to another version, which then becomes the version she wants served. The one way she must not do that is by uploading the same files.